**Two ways to reach Zoom transcripts and summaries**

Transcripts and summaries of Zoom meetings can be reached through the Zoom MCP server either by searching meetings or by going through recordings. Searching means running `search_meetings` and following it with `get_meeting_assets`; going through recordings means running `recordings_list` and following it with `get_recording_resource`. The zoom-mcp skill in the partner-built Zoom plugin for Claude labels the first route Path 1, semantic search and meeting assets, and the second Path 2, recording-oriented retrieval.